**Q: How do I see what `claude purge` would remove before committing? And can it run unattended in a script?**

Claude Code's `claude purge`, which deletes the stored state for one project, has a flag for each case. To preview, add `--dry-run`. It lists each matching item and why it is included, and it deletes nothing:

```bash
claude purge ~/work/my-repo --dry-run
```

For scripts, `--yes` skips the confirmation prompt:

```bash
claude purge ~/work/my-repo --yes
```

The deletion can't be undone, so a dry run is worth doing before you automate it. A third option, `-i`, steps through the deletion plan one item at a time, in place of the single confirmation for the whole plan.